**Read-only uploads that can still reflect later edits**

A Claude for Government user adds a single file to a Claude Desktop conversation, then changes the original while the conversation remains open. The conversation may see that change if the filesystem hard-linked the file instead of copying it. Either way, the sandbox virtual machine gets only read access. This is the handling for individually attached files, which are placed in an uploads directory specific to each conversation.